**Q: I've done plenty of tracing integrations, and my guess is that Claude's OpenTelemetry support only works with a short list of partner vendors. Is that the case?**

No. According to Anthropic, OpenTelemetry tracing on the Claude Platform works with any OpenTelemetry-compatible tool. Partners do play a part, but a different one from what you guessed: setup guides are available from Anthropic's partners. The requirement that Anthropic states is that the tool be compatible with OpenTelemetry, and it does not limit support to partner vendors. Anthropic made this statement when it announced that OpenTelemetry for the Claude Platform was generally available, describing the feature as a way to trace Claude requests in the observability platform you already use.